When linking a workspace to the company's Amazon S3 bucket fails, a coffee-roastery ordering assistant's setup tool runs a homemade rollback that rewrites every workspace setting. Its author isn't sure the rollback is needed.

Usually it isn't. Attaching a customer-owned bucket under Enterprise Frontier Safeguards (EFS, in beta) is an Admin API update, `POST /v1/organizations/workspaces/{workspace_id}`. On failure, read `error.details.error_code`. A request failing with one of these codes changes nothing:

- `human_review_on_with_external_storage`
- `approval_required`
- `baa_confirmation_required`
- `workspace_policy_violation`
- `transcripts_storage_required`
- `storage_not_attachable`
- `storage_profile_mismatch`

The exception is an error whose `message` lists changes that were saved. The tool should surface `message` on every failure, so that an engineer can see whether anything was saved before fixing the cause and sending the request again.